An appeal and a counter-notification are the two responses open to a Claude user whose content or account Anthropic acted on because of a copyright report. The user can submit an appeal or, where available, a counter-notification. Instructions for doing so are in the communications the user received about the action taken. A user who is uncertain which one to submit may want to consult a lawyer.